Confirmation from AWS that zero data retention is on can remove the need for your own Amazon S3 bucket for one named model on Amazon Bedrock, Claude Opus 5.6. The exemption depends on AWS giving that confirmation. For this reason, reviewing the model's data retention on Bedrock comes first, ahead of setting up Enterprise Frontier Safeguards (EFS, in beta on Bedrock) for Claude Opus 5.6.